Bringing in outside counsel is something Claude should recommend when a developing legal matter is significant. The advice belongs in the rapid briefing that a user requests with `/brief incident [topic]`, which covers situations such as litigation threats, regulatory inquiries and IP disputes. The instruction is one of the notes for incident briefs in the `/brief` skill of the legal plugin in Anthropic's knowledge-work-plugins repository.